Doppel, a platform that stops phishing and other social engineering attacks, bars any third-party AI provider from training on customer data through its customer agreement. The agreements Doppel has with those AI providers prohibit the same use. Anthropic's case study also reports that Doppel holds SOC 2 Type II certification along with ISO 27001, 27701 and 42001 certifications.